**Before I bundle a big sample dataset into our plugin: is staying under the 200 MB cap all I need to worry about?**

No. The Plugins API for Claude Enterprise organizations has a content scan, and the scan also looks at how far your files expand. It refuses a plugin version when the files together unpack to more than 50 times the size of the archive that Anthropic stores for that version. Anthropic can change that ratio.

While content scanning is on, uploading such files returns `400`, with a `message` saying that the files are too repetitive. Data files and logs are often the cause. If you get that refusal, remove the repetitive file or shorten it, then upload again.